Deduction work in Justworks can be handled from within Claude through five named tools. For listing, there are `list_deductions` and `list_deduction_types`. For creating, updating and canceling, the tools are `create_deductions`, `update_deductions` and `cancel_deductions`. All five belong to the Justworks Official MCP Server, the Claude marketplace listing that links a company's Justworks HR data to Claude.